**The four Agent SDK customization methods**

CLAUDE.md, output styles, `systemPrompt` with `append`, and a custom `systemPrompt` are the four methods the Claude Agent SDK offers for customizing Claude's behavior. They differ in three respects: where they live, how they're shared, and what they preserve from the `claude_code` preset, the system prompt that the Claude Code CLI uses. CLAUDE.md and output styles are stored as files, while the two `systemPrompt` variants are written in code. In Python the option is spelled `system_prompt`.